**Lost reasoning or a failed request**

Two symptoms point to the same cause on Claude models with preserved thinking, for example Claude Mythos 5.1 or Opus 5.5: the model's earlier reasoning disappears partway through a conversation, or a request is rejected outright. Both follow from the client altering content between requests after it was first sent. When the reasoning past the edited point is discarded, the Claude API outcome is called `drop_block`; when the whole request fails, it is called `error`. Clients that only append, and never modify sent content even as a side effect, see neither symptom.